Lyft rolled out Claude in customer support in two stages, starting with drivers. Driver needs are complex and varied, and driver onboarding layers region-specific requirements on top of platform-wide policies. Anthropic's case study calls this a nuanced, educational task where Claude excelled. Lyft then expanded to rider support, going beyond simple Q&A to handle charge disputes, ride experiences and other issues that previously required human investigation.